**Stopping a long procedure from weighing on every Claude Code task**

`CLAUDE.md` is loaded into each Claude Code session, so a lengthy release procedure written there comes along even when the job is a bug fix with no connection to releasing. The lighter arrangement exposes just a name and a description per session and defers the complete text until a task needs it. That is how a skill works, provided it is one Claude can start by itself. Moving the procedure into `.claude/skills/<name>/SKILL.md` gets this on-demand loading.